# Two Profiles: A Project for Play and a Project With a Roadmap

Among the special prizes at Anthropic's Built with Opus 4.7 Claude Code hackathon, two went to builders with very different plans for their work.

## Play: Virtual Puppet Theater

Curiosity about Opus 4.7's spatial reasoning led full stack developer Rene Hangstrup Møller to build a puppet show for the browser, which earned Most Creative Use of Opus 4.7. Webcam video and voice are the inputs. The user's puppet copies their movements live, an AI companion puppet banters back, and speech can transform the scenery or call up 3D props.

Claude Opus 4.7 supplies the companion's dialogue and the props, reached through the Anthropic SDK by a small WebSocket server. Around it sit Bun, Vite and TypeScript; MediaPipe hand tracking in WASM; Three.js drawing the 3D stage at 60 fps; the Web Speech API for voice input; and ElevenLabs for voice output, backed up by browser speech synthesis. For Møller the project was about learning and fun, with no product plans. He noted that the code is available "if anyone wants to take it further."

## Roadmap: MaestrIA

Benjamin Torralbo's home repair app, the "Keep Thinking" Prize winner, came with a list of intended additions as of June 2026: new builds, hardware-store integration, formal budgets, contracts, reviews and a certification system. His father is a certified Maestro Mayor carpenter, and Torralbo wants one such expert eventually encoded for every trade, among them carpenters, architects, plumbers, electricians and masons.

His prize credits fund app development, a live pilot that digitizes his father's company, and his own technical growth. He said Claude Code let him build software "that can help 280,000 more maestros like him in Chile."